The estate-and-tax-brief skill, from Anthropic's Claude for Financial Advisors plugin, names a specific way the closing chat message can fall short. That message owes the advisor three things: go-deeper directions, the format question about converting the brief to .docx or .pdf, and questions about missing sources. According to the skill, a close that asks for the manual recap of the last meeting but drops the format question "is a miss the advisor won't notice, because they don't know it was owed."